**Timeline: SK Telecom's Path With Claude, From Evaluation to Plans**

Anthropic's case study of SK Telecom (SKT) gives no dates for the project, but its account can be arranged in stages. Quotations come from Eric Davis, Head of AI Tech Collaboration Group at SKT.

**Starting conditions.** Customer expectations in Korea were high and continuing to rise. "Korea is a very urgent society," Davis said. "If you're one minute late, you're ten minutes late."

**Selection.** SKT evaluated multiple large language models and chose Claude on three requirements: brand safety, natural communication abilities and the performance of the Amazon Bedrock integration. Brand safety ranked first. Davis called anything that tarnishes the brand "just a no-go" and said that Anthropic's "huge focus on safety really stood out."

**Deployment.** Two key solutions went into use, In-Call Assist and Post-Call Processing. The second automates routine tasks after a call, including summarization, topic classification, to-do list generation and sentiment analysis, and humans keep oversight of what it produces.

**Results.** Agent evaluation scores for the Claude-powered solutions moved from 3.3 to mid-4s. The case study says that level satisfied SKT's rigorous standards for service deployment, and it reports greatly improved agent wellbeing and service quality.

**Plans.** Davis said that SKT was going to build "a way more multilingual, way deeper model." The case study adds that workforce shifts will push automation higher, while SKT stays committed to enhancing rather than replacing the personal connections that distinguish exceptional customer service.